Joining `4471-B Rev 2` to `4471-B` requires removing the revision, but the revision itself must survive. It is moved to a dedicated column, and the report notes that only one side of the join carried revision data. The match is allowed because a revision adds information about a part without making it another part. This preserve-never-discard handling governs rung 5, "Strip revision suffix," of the normalization ladder in the `data-consolidate` skill of the Claude for Manufacturing plugin.